**Q: Our Anthropic account team just confirmed we're eligible for Claude Opus 5.6 under Legacy ZDR. Is there more paperwork?**

That depends on how you use the model. For your own internal use and for non-promptable offerings, the account team's confirmation is enough, and you sign no additional terms with Anthropic to use Claude Opus 5.6 under legacy zero data retention (Legacy ZDR). The same holds when you use Claude through a cloud provider and your Anthropic account team has confirmed eligibility there.

Promptable offerings carry one more step. Before using Claude Opus 5.6 for them, you have to accept the Platform Zero Data Retention terms. That step drops away only if terms you have already signed cover Claude Opus 5.6.